Only two kinds of actor can touch a Security posture attestation without triggering this query: a `system_actor`, and a `user_actor` whose ID is on your list. Anything else that records, changes, re-saves or clears an attestation raises an alert.

```sql
type == "org_security_control_attestation_updated"
AND actor.type != "system_actor"
AND NOT (actor.type == "user_actor" AND actor.user_id IN allowed_user_ids)
```

Your SIEM (security information and event management) system keeps the list, matched on `actor.user_id` and not on `actor.email_address`, which shows the address at recording time. This query over Compliance API Activity Feed activities is Anthropic's sample allowlist rule.